**Q: Percentages don't help me much. What does a Claude Sonnet 5 session cost in dollars on the 5-minute versus the 1-hour prompt cache when users wander off?**

Anthropic ran a 20-issue triage job on Claude Sonnet 5, priced at a cache read of $0.20 USD per million tokens, and inserted pauses before a random share of turns. Cost per session in USD:

| Turns paused | 5-minute cache | 1-hour cache |
| --- | --- | --- |
| None | $0.60 | $0.70 |
| 5% | $0.69 | $0.70 |
| 10% | $0.99 | $0.71 |

The 1-hour setting barely moves, while the 5-minute setting climbs as pauses increase. Don't read the tie at 5% as the general crossover: in that draw, the pauses happened to land where the cached prefix was small.